`--state` names the file that carries memory from one `axt-verify run` to the next when verifying Anthropic's Access Transparency transparency log (beta). A run starts from that file and uses the checkpoint saved there, a signed commitment to the log's entries, to prove the current log extends it by appending only. It also compares events it verified earlier against what it recorded about them at the time. When the run ends, the new checkpoint and its progress are written back to the file, ready for the following run.